A developer who needs responses to match a JSON schema uses structured outputs on the Claude Platform. Running Python, producing visualizations or analyzing data inside an API call is handled by code execution, and connecting Claude to hundreds of external tools and APIs is handled by tool use, which widens the range of tasks it can perform. All three are capabilities of the Messages API, which Anthropic describes as the way to reach Claude's frontier models with full control and customization.